A developer whose Model Context Protocol (MCP) server needs a code for a failure that specification 2026-07-28 does not cover should pick an integer below `-32768` or above `-32000`. Numbers from `-32768` to `-32000` make up the JSON-RPC reserved range, and new codes for undefined purposes SHOULD stay out of it. All other integers are open for application-defined errors.